**Total beginner question: what special data handling options can a company get for the Claude API, and are they all finished products?**

Anthropic offers three arrangements: legacy zero data retention (Legacy ZDR), HIPAA readiness, and Enterprise Frontier Safeguards (EFS ZDR). One of them, EFS ZDR, is in beta. Coverage is determined feature by feature, and Anthropic's feature eligibility table lists which API features each of the three arrangements covers, so check it for the features you plan to call. Standard retention outside these arrangements is described in two policies on privacy.claude.com: the commercial data retention policy and the consumer data retention policy.